StockPilot's `forecasting` skill, from the Code with Claude 2026 workshop on decomposing an inventory-management agent, splits demand forecasting into two paths. Path A has the agent compute the forecast itself through code execution. Path B has it spawn a forecaster subagent, a separate agent with its own context window. The skill asks the agent to pick deliberately, and it gives a cost for each wrong choice: "using a subagent when you don't need one wastes turns; skipping it when you do gives you a bad number."